Which header string goes with deployments, and is it the one for memory stores? A developer on a sports-highlights service has been looking these up for every raw HTTP call and would like to stop.

The Anthropic CLI (`ant`) removes the lookup. Six Claude API resources in beta sit behind a `beta:` prefix: agents, sessions, environments, deployments, vaults and memory stores. When a command uses the prefix, `ant` attaches the right `anthropic-beta` header itself:

```sh
ant beta:agents retrieve --agent-id agent_01...
ant beta:sessions:events list --session-id session_01...
```

Neither line carries a header, and none should be added. The `--beta <header>` flag exists for overriding the automatic value, so she reaches for it only when she deliberately wants something different from what `ant` would send.